**Greying out blocked models without copying the rules**

Chen builds an internal launcher whose model picker greys out the models that administrators block. He wrote his own matching code, which can disagree with Claude Code, and he can't tell a machine without a policy from one whose policy failed to load.

Version 0.3.323 of the Claude Agent SDK for TypeScript added two features for hosts, the apps that run sessions. Both were marked alpha.

- `matchDeniedModels()` tells a host which models a `deniedModels` list blocks, by Claude Code's own entry rules.
- `machinePolicy.didNotLoad`, in the result of `resolveSettings()`, tells a host when a machine policy source may be there and did not load.

Chen can replace his matcher with `matchDeniedModels()` and check `machinePolicy.didNotLoad` to warn users. The field says that a policy source may be there, not that one certainly is.